A Managed Agents agent is represented in Python by the type `BetaManagedAgentsAgent`. A POST to /v1/agents creates one, and a GET on that path lists agents as `SyncPageCursor[BetaManagedAgentsAgent]`. For a single agent, /v1/agents/{agent_id} is read with GET and updated with POST, and a POST to /v1/agents/{agent_id}/archive archives it. The Anthropic Python SDK keeps these operations in its beta namespace, on `client.beta.agents`.

```python
client.beta.agents.create(**params) -> BetaManagedAgentsAgent
client.beta.agents.list(**params) -> SyncPageCursor[BetaManagedAgentsAgent]
client.beta.agents.retrieve(agent_id, **params) -> BetaManagedAgentsAgent
client.beta.agents.update(agent_id, **params) -> BetaManagedAgentsAgent
client.beta.agents.archive(agent_id) -> BetaManagedAgentsAgent
```